**`processing_status` on a `MessageBatch`**

`processing_status` reports the processing status of a batch in the Claude Message Batches API. It is a field of the `MessageBatch` object, which `POST /v1/messages/batches` returns when a batch is created. The field takes one of three string values: `"in_progress"`, `"canceling"` or `"ended"`. A response for a batch that is still being worked on includes this line:

```json
{"processing_status": "in_progress"}
```